On Windows, `ALLUSERSPROFILE`, `SystemDrive` and the `CommonProgramFiles` variables belong in user or managed settings for Claude Code. Values placed at the project or local level stopped being applied with the September 29, 2026 release, Claude Code 2.1.285. The part of the configuration that changed is `env` in project and local settings.